**Tool Reference: The Levels Connector for Claude**

The Levels connector is offered in the Claude marketplace at claude.com/marketplace/plugins/levels. Levels is a service that links a continuous glucose monitor, food logs and lab results. Through the connector, a user puts plain-language questions about that glucose, meal and lab data to Claude and logs entries from the chat. The listing names 24 tools, and each name starts with one of four verbs: create, delete, get or list.

**Create (4 tools).** These are `create_custom_food`, `create_food_log`, `create_log` and `create_recipe`.

**Delete (4 tools).** These are `delete_check_in_answer`, `delete_log`, `delete_manual_lab_results` and `delete_saved_food`.

**Get (14 tools).** Six of them concern glucose and related data. Three carry glucose in the name:

- `get_glucose_readings`
- `get_glucose_spikes`
- `get_glucose_summary`

The related three are `get_day_stats`, `get_trends` and `get_zones`.

Eight more tools begin with the same verb:

- `get_check_ins`
- `get_insights`
- `get_lab_results`
- `get_lab_upload_link`
- `get_log`
- `get_message_thread`
- `get_profile`
- `get_program`

**List (2 tools).** These are `list_clients` and `list_health_documents`.

Lab results appear in three of the names across two groups: `get_lab_results` and `get_lab_upload_link` among the get tools, and `delete_manual_lab_results` among the delete tools. Check-ins appear in two, `get_check_ins` and `delete_check_in_answer`.